**Q: Hi all, first Zoom bot here. I'm using the Meeting SDK for Linux, I call join, and then nothing happens. No callbacks, no error, it just sits there. What did I forget?**

Check whether your program runs a GLib main loop. According to the Zoom plugin's `meeting-sdk/linux` skill, SDK callbacks are executed through the GLib event loop, so without one they never fire and the join hangs indefinitely. Include the GLib header, create the loop and run it:

```cpp
#include <glib.h>

GMainLoop* loop = g_main_loop_new(NULL, FALSE);
g_timeout_add_seconds(10, check_meeting_status, NULL);
g_main_loop_run(loop);
```

`g_main_loop_run(loop)` blocks until the loop is quit. For periodic work, register a timeout with `g_timeout_add_seconds`, as the middle line does for a `check_meeting_status` function with an interval of 10 seconds.